**Our org has HIPAA readiness switched on. Can I still pull a local Claude Code transcript from two months ago via the Compliance API?**

No, that session is past the storage window. When an organization has HIPAA readiness enabled, its local session data (sessions that users run on their own machines or in Claude add-ins) is stored for 30 days, so a two-month-old transcript is no longer available.

The setting also narrows which products are covered. With HIPAA readiness enabled, the local session endpoints hold data for Cowork and Claude Code only, and local sessions from other Claude apps and add-ins are not included. A job that needs these transcripts has to retrieve them within the 30 days.